A contributor is writing code for Anthropic's Rust SDK that takes part of an API reply and sends it back in a follow-up request. His first draft copies the typed fields one by one into a fresh value. The CLAUDE.md file in anthropic-sdk-rust says to carry the raw data across instead, because rebuilding it from typed properties drops whatever this SDK version doesn't model.

Three more rules apply to his request. A value he means to omit has its key left out and is not sent as `null`, because the API can treat the two differently. An empty list is a real value and must not be treated as absent. And since he is writing a helper, meaning hand-written public code built on the generated client, it never changes a list or map the caller passed. It copies it first.